Message threads became supported in the API coverage of the google-cloud-sdk package, which is kept in Anthropic's TypeScript SDK repository, anthropics/anthropic-sdk-typescript, on 2026-10-22. A developer checking which release of the package first listed support for message threads will find it between 1.0.0 (2026-10-21) and 1.2.0 (2026-12-09): the feature shipped in 1.1.0.